A code reviewer spots a line in a setup guide that loosens the permissions on a private key. Her instinct is to remove it, and she asks whether it is a mistake.

It is not. In the `/create-docker-mcp-tunnel` setup from the mcp-tunnels plugin, this step is marked as required:

```bash
chmod 644 data/tls.key
```

OpenSSL writes the server key with mode `0600`. The container for mcp-proxy, Anthropic's proxy that terminates the MCP tunnel's inner TLS handshake, runs as a non-root user and must be able to read that key. Changing the mode to `644` gives it that access.

The key remains sensitive. It lives under `data/`, which the command's `.gitignore` already excludes, along with `.env`. The reviewer leaves the line in place.